A support team lead asks two questions in a row. One is vague: what do people think about offering phone support? The other names an internal project by its acronym and limits the search to one channel. The search-strategy skill in Anthropic's enterprise-search plugin treats them with different search methods.

Semantic search, which takes a natural language question, is preferred for conceptual questions ("What do we think about..."), for questions where the exact keywords are unknown, and for exploratory queries. Keyword search is preferred for known terms, project names and acronyms, for exact phrases the user quoted, and for filter-heavy queries using `from:`, `in:` or `after:`. The phone support question suits semantic search, and the acronym question suits keywords. The skill's chat examples show both, semantic first:

```
query: "What is the status of project aurora?"
query: "aurora in:#engineering after:2025-01-15"
```